# Design note: who controls what in Claude Code channels

A channel is an MCP server that injects events into a live Claude Code session. In the research preview, control over channels is divided among several layers.

**Organization availability.** The starting point follows the authentication method. claude.ai Team and Enterprise organizations begin blocked and stay so until an Owner enables channels. Anthropic Console sign-ins with an API key begin permitted, with one exception: an organization that deploys managed settings is blocked until it sets `channelsEnabled`.

**Plugin approval.** Anthropic maintains an allowlist, and by default any plugin on it can register as a channel. Admins of Team, Enterprise, and Console organizations can replace it through the managed setting `allowedChannelPlugins`, which requires `channelsEnabled: true`. The replacement can trim the official plugins, admit channels from an internal marketplace, or combine the two.

**Session opt-in.** The user names the approved channels wanted for a given session with `--channels`.

**Sender filtering.** Inside the Telegram, Discord, and iMessage plugins, direct messages are checked against a sender allowlist. A direct message from someone else gets through only after the session's user adds that person.

**The development path.** A channel still being built is tested through a separate flag, in either of these forms:

```bash
claude --dangerously-load-development-channels plugin:<name>@<marketplace>
claude --dangerously-load-development-channels server:<name>
```

This path remains subject to the first layer, because `channelsEnabled` blocks the development flag along with all other channels when it is off.